**Q: Which skills make up the morning pulse, and in what order?**

The `morning-plant-pulse` skill is Chain 3 of the Claude for Manufacturing plugin, and it has three members that run in sequence:

```
data-consolidate → daily-production-report → publish
```

First, `data-consolidate` handles the join of last night's planning, production and maintenance exports. Second, `daily-production-report` covers OEE, the rankings and the reschedule scope boundary. The third member is not a separate skill. It is the publish step of `morning-plant-pulse` itself, which creates or updates the site's Operations Command Center dashboard in the user's own Claude artifact store.